**Q: Why does the litigation-legal setup interview care how a solo lawyer tracks limitations deadlines?**

The `/cold-start-interview` skill in Anthropic's claude-for-legal litigation-legal plugin treats statute of limitations (SOL) tracking as the solo equivalent of the "materiality / reserve trigger" it uses for in-house counsel. Its stated reason is that "missing a SOL is the failure mode that ends a solo career." So it asks solo practitioners how they track SOL cutoffs across the caseload and wants the real answer, whether that is a calendar, case-management software, a paper docket or memory. The skill's phrase for what to record is "whatever's real."